Before enabling Claude Code cloud sessions or Remote Control, a Claude Enterprise organization with a Business Associate Agreement needs to know which HIPAA setup it has. The `/status` check in a local Claude Code session can't settle this, because it shows the same result under the earlier (local mode) configuration and the unified one. An Owner answers the question by opening **Organization settings > Data and privacy** and looking under the **HIPAA configuration** row. A check mark with no button on a row titled **Unified HIPAA configuration** confirms that the unified configuration is in effect.